**Glossary: terms you meet when using Claude from Rust**

These entries describe the `anthropic` crate (0.1.0 and later), the beta Rust SDK for the Claude API.

**Auto-pager.** The mode in which the SDK requests every page of a listing for you. Where you would write `.await` after a `list()` call, write `.auto_pager()` and then loop on `try_next().await?`. A plain `.await` returns a single page.

**Fallbacks.** The server-side `fallbacks` feature, which stands in for refusal fallback middleware, a helper that this SDK does not include. Some platforms lack `fallbacks`; on those, your own code retries the request on the fallback model.

**Manual tool-use loop.** The loop that you write to handle Claude's tool calls. It is needed in Rust because the SDK has no tool runner.

**MCP support.** The SDK ships no MCP helpers. The two routes open to you are the MCP connector and declaring the MCP server's tools as tools of your own.

**`OptionExt`.** The item to import, as `anthropic::OptionExt`, when you want to hand an `Option` to the setter of a nullable field (a field that accepts `null`). It supplies the next two methods.

**`.or_null()`.** Turns `None` into an explicit `null` in the request. A `null` often clears a value that is already stored, so this method suits a deliberate reset.

**`.or_unset()`.** Turns `None` into an absent field: the request is sent without it. Choose this method when you have no value to supply and only want the field left out.